**Custom tool policies and async tools for Managed Agents in Java**

A Java developer who wants to give a Managed Agents custom tool a policy uses the field that custom tools gained on 2026-12-09, named `permission_policy`. For async tools, the same Anthropic Java SDK release extended two other Managed Agents resources, sessions and deployments, with a field named `async_tools`. Both changes came in anthropic-sdk-java version 3.19.0.